**`BetaToolUseBlock`**

`BetaToolUseBlock` is the general tool use object in the Claude beta Messages API:

```
type: "tool_use"
id: string
input: map[unknown]
name: string
caller: optional BetaDirectCaller or BetaServerToolCaller or BetaServerToolCaller20260120
toolset_name: optional string or null
```

The `name` must be at least 1 character long, while `caller` and `toolset_name` are optional. For a toolset member tool_use, `toolset_name` gives the toolset family. Its length is 1 to 64 characters, and it matches the pattern `^[a-zA-Z0-9_-]+$`.